Sam administers Claude for a design-software company. A developer forwards a screenshot from Claude Code reading "You've hit your individual spend limit" and asks to be unblocked before an afternoon deploy. Sam isn't sure whether this is Anthropic's restriction or the company's own.

It is the company's own. The messages "You've hit your individual spend limit", "org's monthly spend limit", and "team's shared budget" mean that the developer's request would be billed to usage credits, and those credits have reached a spend limit that an admin set.

To let the developer continue, Sam opens **Organization settings > Usage** at claude.ai/admin-settings/usage and increases the limit that the message names, here the individual one. There is one alternative: when the message also names a plan reset time, the developer can wait until then, and Sam can leave the limit unchanged.